`paused_reason` is a read-only attribute of the `anthropic_beta_deployment` resource in the Anthropic Terraform provider, where a deployment is a configured instance of an agent. It has two nested attributes, `error` and `manual`, both read-only. Inside `paused_reason.error` is another attribute named `error`, so the path `paused_reason.error.error` holds the failed run's error.